A newsletter publisher wants an agent to assemble a market digest on a schedule, with the schedule kept in version-controlled infrastructure code. The developer would also like that code to read the account's rate limits. The company has accounts on both Google Cloud and AWS and hasn't picked one for this job.

In the Anthropic Terraform provider, the choice of platform matters here. `anthropic_beta_deployment`, the resource for scheduled deployments of Claude Managed Agents, calls a beta API and is usable on Claude Models on Google Cloud (Anthropic managed). So are the `anthropic_rate_limits` and `anthropic_workspace_rate_limits` data sources. None of the three is among the types usable on Claude Platform on AWS.

To manage the digest's deployment and read rate limits through Terraform, the publisher should choose the Google Cloud platform over Claude Platform on AWS.